**Getting finished reports into the right folder**

After each long task, a parks department program manager digs through app folders for the spreadsheet Claude built and drags it to the folder where he keeps quarterly reports. He would like it to land there the first time.

Cowork, the Claude Desktop mode for longer tasks with a local workspace folder, handles this on Claude for Government in two steps. First he attaches his quarterly reports folder to the Cowork task. Then he asks Claude to save the files there, for example: "Save the summary spreadsheet in the folder I attached."

Attaching comes first because shell commands run inside a sandbox virtual machine. On the device, they can write only to attached folders and to the task's working folder inside the application data directory. A folder that he only names, without attaching it, is out of a shell command's reach.